**My SDK tool runner just quit at `max_tokens` even though I enabled Resumable Messages. Shouldn't it keep going by itself?**

Only if the SDK's automatic resuming is in use. With the Resumable Messages beta on the Claude API (header `resumption-2026-10-08`) and no automatic resuming, a tool runner stops when it hits `max_tokens` or the server timeout.

If you work through the SDK's thread helper, which manages a message thread, you have two ways to continue the paused turn: create a new tool runner on that thread, or send a request with no messages. Either way, the helper sends the resumption token, so you don't pass it yourself.

With automatic resuming, both the tool runner and the thread helper resume the turn for you.